`autoAllowBashIfSandboxed` decides whether sandboxed Bash commands are approved automatically in the Claude Agent SDK for TypeScript. Version 0.3.325 changed the `sandbox` option so that these commands were no longer auto-approved unless the setting is `true`:

```ts
autoAllowBashIfSandboxed: true
```

An app that uses the `sandbox` option and relied on automatic approval before 0.3.325 has to set this value to keep that behavior after upgrading.